When the account ID in a submitted allow form differs from the account logged in to that browser's session, your connector's authorization server doesn't continue. It shows the login page, or presents the screen again for whoever is logged in. The check exists because a browser can be tricked into the wrong login, an emailed sign-in link being one method. The form itself is a `POST` covered by CSRF (cross-site request forgery) protection with a session-tied token, and framing by other sites is blocked. These measures protect the permission screen in sign-up with Claude (beta).